In a Claude Platform organization, the IP allowlist (beta) restricts UI access to the Claude Console and applies to these Claude API endpoints: Messages, Message Batches, Token counting, Models, Files, and Skills. The check holds for requests made with an API key and for requests made with a Workload Identity Federation token, the short-lived credential that can be used instead of a key.